A research assistant that runs many web searches per request fills its context window quickly if every result is loaded whole, which is how basic web search (`web_search_20250305`) behaves in the Claude API. Claude 4.6 and later models and Claude Mythos Preview can instead write and run code that keeps only the relevant parts, which reduces token use. That capability is called dynamic filtering, and it comes with web search tool versions `web_search_20260209` and later.